Noor's chat application connects to dozens of third-party MCP servers, many of them rarely updated. She wants to request fetch-later handling for slow calls but worries that older servers will choke on it, so she has sketched a handshake to agree on versions first.

The design of SEP-1686 (Tasks), the Model Context Protocol proposal created 2025-10-20, needs no such handshake. Task information travels in `_meta`, the metadata kept apart from request parameters. A server that doesn't support tasks can ignore that content without breaking request processing, because the parameters remain valid and complete and the operation proceeds normally. The feature is backward compatible and purely additive, with no protocol version negotiation, so Noor can attach task metadata and drop her handshake.

This reasoning belongs to the experimental tasks feature in the `2025-11-25` specification; she should check the current specification for authoritative requirements.